**I typed `/advisor fable` and it didn't stick. A colleague has Fable in `advisorModel` and gets no advice either. Bug?**

Not if your accounts still owe the consent to bill Fable usage to usage credits, which some plans require. Until it's accepted, Claude Code won't save Fable as the advisor, the deprecated second model that Claude consults mid-task. That holds whether you type `/advisor fable` or choose Fable in the `/advisor` picker, and the picker directs you to `/model fable` instead.

Your colleague's case has the same cause: with Fable already saved as `advisorModel` and no consent given, Claude Code sends requests without the advisor. Accept by running `/model fable` and choosing to continue on Fable, which also saves Fable as the selected model.